Every URL origin that Claude Platform's web fetch tool recognizes is enabled at first, with the value `{"type": "all"}`. Any of them can be changed to `"none"`. The two tool-result origins, `client_tool_results` and `server_tool_results`, also allow an `"only"` or `"except"` filter listing tools by name, while `user_input` has no such filter. The optional parameter holding these three keys is `url_sources`, usable with `web_fetch_20260318`, `web_fetch_20260309`, `web_fetch_20260209`, and `web_fetch_20250910`.

```json
{
  "type": "web_fetch_20260309",
  "name": "web_fetch",
  "url_sources": { "user_input": { "type": "none" } }
}
```